# Checklist for an Unattended Nightly Job on Managed Agents (Rust)

Use this list before scheduling a Rust program that runs a Claude Managed Agents session with nobody at the keyboard. The session methods are beta and live under `client.beta()`.

1. **Is the stream open before the prompt goes out?** Call `client.beta().sessions().events().stream(&session.id).await?` first and send `BetaManagedAgentsEventParams::user_message("...")` second. Events from before the stream opened are not delivered on it.

2. **Are paused calls denied?** `AgentToolUse`, `AgentMcpToolUse` and `AgentCustomToolUse` events may carry an `evaluated_permission` of `Allow`, `Ask` or `Deny`. A call marked `Ask` waits for a `user_tool_confirmation`. With no one watching, the answer is deny. A handler that allows every paused call is never acceptable.

3. **Does an unrecognized permission block execution?** When a custom tool call has `None` or any value outside those three, the job must not run the tool. Returning `Err(anthropic::Error::other(problem))` stops the loop and leaves the session open.

4. **Does the job survive an error event?** Log `event.error` from `SessionError` and read on. If the session gives up, an idle or terminated event comes afterwards.

5. **Are the exits correct?** Break on `SessionStatusTerminated`, and on `SessionStatusIdle` unless its stop reason is `"requires_action"`.

6. **Will the morning log explain an early stop?** The idle event's optional `stop_details` reports cases such as a refusal.

The following arms cover items 4 to 6, with `Event` standing for `BetaManagedAgentsStreamSessionEvents`:

```rust
Event::SessionError(event) => eprintln!("Session error: {:?}", event.error),
Event::SessionStatusIdle(idle) => {
    if let Some(details) = &idle.stop_details {
        eprintln!("Stopped early: {}", details.kind());
    }
    if idle.stop_reason.kind() != "requires_action" {
        println!("Stopped: {}", idle.stop_reason.kind());
        break;
    }
}
Event::SessionStatusTerminated(_) => break,
```